Five calls requested, five answers owed: in the Claude API, the number of results must equal the number of tool requests in Claude's turn. Whether the developer's code fired all five at once or worked through them one by one makes no difference to the reply. All five answers travel together in the next user message. Each answer is a `tool_result` block, each request it answers is a `tool_use` block, and the `tool_use_id` field on the result names the request it belongs to.